A payroll startup's style guide says each endpoint returns the same envelope: an outcome, the content, any problems, and tracing details. The engineer adding a Claude-backed endpoint wants one Python definition of that envelope that Claude will follow.

Structured outputs fit, because they make Claude's response follow a JSON schema sent with the request. In Python the envelope becomes a Pydantic class with four fields:

```python
from pydantic import BaseModel


class Payload(BaseModel):
    message: str


class APIError(BaseModel):
    code: str
    detail: str


class Metadata(BaseModel):
    request_id: str


class APIResponse(BaseModel):
    status: str
    data: Payload
    errors: list[APIError] | None = None
    metadata: Metadata
```

`status` is a string, `data` is a `Payload`, `errors` is an optional list of `APIError` items that defaults to `None`, and `metadata` is a `Metadata` object. The engineer passes `output_format=APIResponse` to `client.messages.parse` in the Anthropic Python SDK, on a supported model such as `claude-opus-5-6`, and reads `response.parsed_output`.